Anthropic's case study of Solvely, the Claude-powered learning platform, cites two individual students whose grades rose. One physics student went from 62% on their first midterm to a B average. One AP Calculus student improved from C to B+ within two months and said, "The breakdown of each step and explanation of WHY we do each part made everything click."